# Mixed TTLs in one request: ordering and billing positions

A cache breakpoint is a `cache_control` marker on a content block in a Claude Messages API request. One request may carry breakpoints with both available lifetimes, the default 5 minutes and the extended 1 hour. The constraint is order: longer TTLs come first, so a 1-hour entry must appear before any 5-minute entry. This Python example follows that rule:

```python
response = client.messages.create(
    model="claude-opus-5-6",
    max_tokens=1024,
    system=[
        {
            "type": "text",
            "text": "Long, stable reference material...",
            "cache_control": {"type": "ephemeral", "ttl": "1h"},
        },
        {
            "type": "text",
            "text": "Context for the current task...",
            "cache_control": {"type": "ephemeral"},
        },
    ],
    messages=[{"role": "user", "content": "Summarize the open items."}],
)
```

To bill such a request, the Claude API locates three positions, each measured as a token count:

1. `A` marks the last cache hit in the prompt, and is 0 when nothing hits.
2. `B` marks the last 1-hour `cache_control` block after `A`, and equals `A` when there is no such block.
3. `C` marks the last `cache_control` block of any TTL.

These positions split the cached prefix into three spans. The first `A` tokens are charged as cache reads, the next `(B - A)` tokens as 1-hour cache writes, and the final `(C - B)` tokens as 5-minute cache writes. Because `A` is the last hit, a `B` or `C` larger than `A` is necessarily a cache miss.

One exception governs what counts as a hit. When the matching entry was cached with a 5-minute TTL and a 1-hour `cache_control` block later in the prompt misses, that hit is not counted in setting `A`.